**Our evaluation harness submits batches to Claude Opus 4.8. What would change on the bill if we pointed it at Opus 5, 5.5 or 5.6?**

Going to Claude Opus 5 leaves the per-token rates where they are. In the Message Batches API, Opus 5 and Opus 4.8 both cost $2.50 per million tokens (MTok) of input and $12.50 / MTok of output. Claude Opus 4.7, Opus 4.6 and Opus 4.5 carry those rates too.

The lower rates begin with Claude Opus 5.5. It and Claude Opus 5.6 are priced at $2 / MTok for batch input and $10 / MTok for batch output. A batch with 10 million input tokens and 1 million output tokens costs $37.50 at the Opus 4.8 rates and $30 at the Opus 5.5 or Opus 5.6 rates.